The payload that a monitoring system sent to PagerDuty is kept in `body.details` / `body.cef_details` on each raw trigger event grouped under an incident. PagerDuty calls these events alerts. Per the pagerduty-api skill in Anthropic's claude-tag-plugins repository, resolving one, or moving it to a different incident, is done with `PUT /incidents/{id}/alerts/{alert_id}`. To read them for an incident, with `statuses[]` set to `triggered` or `resolved`, `alert_key` or `sort_by` as parameters, call `GET /incidents/{id}/alerts`.